**Java service here. I'm measuring how long sessions run using Claude Managed Agents webhooks. Which time value is the real one?**

Use the event payload's timestamp: `created_at` in the JSON, exposed as `createdAt` in Java and PHP and as `CreatedAt` in C# and Go. It records when the event occurred.

Leave the `webhook-timestamp` header out of your calculation. It marks when one delivery attempt was signed, and Anthropic regenerates it on every retry so that the SDK's freshness check, which rejects payloads older than 5 minutes, doesn't reject retries. A retried event in the Managed Agents beta would therefore look later than it was if you trusted the header.